Listing a user's PAC accounts in Zoom is done through one API, "List a user's PAC accounts", and three classic OAuth scopes are associated with it. To view one's own audio conference info, the scope is `pac:read`. To view the audio conference info of all users, it is `pac:read:admin`. The third is `pac:master`. According to the classic OAuth scopes file in the partner-built Zoom plugin for Claude, none of these PAC scopes has any other associated API.